Bringing coverage policies, coding systems and clinical guidelines together in one place is the purpose Anthropic gives for connecting Claude to a healthcare organization's ecosystem. A sample clinical note on Anthropic's healthcare solutions page illustrates the idea: it codes acute bronchitis as J20.9 and lists ICD-10 and the NPI Registry as the connectors used. Those two are among four data connections that Anthropic names for Claude in healthcare, the others being PubMed and the CMS Coverage Database.